The `tools` array of an async tools request on the Messages API (Claude Opus 4.8 and newer models) holds the slow custom tool in its ordinary form, followed here by the wait tool. No field in the custom tool's entry marks it as async. A call becomes async when the application answers it with a `tool_result` whose `status` is `"running"`.

```json
[
  {
    "name": "run_tests",
    "description": "Run the test suite of one package. A run takes minutes.",
    "input_schema": { "type": "object", "properties": { "package": { "type": "string" } }, "required": ["package"] }
  },
  { "type": "wait_20261101", "name": "wait" }
]
```